**Decision guide: elicitation or a confirm widget in an MCP server**

An MCP server sometimes needs a yes or no from the user. The `build-mcp-app` skill, part of the `mcp-server-dev` plugin in anthropics/claude-plugins-official, includes a confirm dialog template, and its widget-templates reference also says when to leave that template aside.

*If the confirmation is simple,* prefer elicitation, which asks through a native form. The reference points to the `elicitation.md` file among the `build-mcp-server` skill's references for that path.

*If the prompt needs custom styling, or context beyond what a native form offers,* use the confirm widget.

Choosing the widget commits the tool to a specific return shape, in which `confirmLabel` is optional:

`{ content: [{ type: "text", text: JSON.stringify({ message, confirmLabel? }) }] }`

The widget shows `message` above two buttons, Cancel and Confirm, and `confirmLabel` overrides the text of the second one. The user's answer goes back to the conversation as a user message through `app.sendMessage`, the same call that the skill's picker widget uses. Here `app` is the widget's instance of the `App` class from `@modelcontextprotocol/ext-apps`:

```javascript
document.getElementById("confirm").addEventListener("click", () => {
  app.sendMessage({ role: "user", content: [{ type: "text", text: "Confirmed." }] });
});
document.getElementById("cancel").addEventListener("click", () => {
  app.sendMessage({ role: "user", content: [{ type: "text", text: "Cancelled." }] });
});
```

*If the next question is whether to build the dialog in React or Vue,* the templates go without either on purpose. The reference reasons that widgets are small enough that the cost of hydrating such a framework usually isn't worth it, and the confirm dialog is written as plain HTML, CSS and event listeners.